A rate limit message that shows up during a biomedical literature search in Claude calls for a simple fix: pause for a short while and retry. The message comes from limits placed on the server in order to follow NCBI guidelines. Those limits are part of how the PubMed connector for Claude operates.